A hosted-agent model, in which the enterprise can manage and enforce while users get as much utility from agents as possible, is something every enterprise should be planning to move toward, in the view of one investment-firm executive. He also held that governance grows in importance as agents become more capable and carry out longer, multi-step actions. The view was expressed in a September 2026 Anthropic interview by Charlie Flanagan of Balyasny Asset Management.